After learning that Claude Opus 5.6 comes with one hosting arrangement on Microsoft Foundry, the developer of a furniture-assembly help desk assumes that its sibling is limited in the same way. She nearly rules out Azure hosting for the whole project.

Claude Sonnet 5.6 is not limited like that. On Microsoft Foundry it has both hosting options, Hosted on Anthropic and Hosted on Azure. The single-option rule belongs to Claude Opus 5.6, which is Hosted on Anthropic only.

With Claude Sonnet 5.6 she can choose either option, and the server-side tools may inform the choice. Web search and web fetch are GA on Foundry, but Hosted on Azure offers only the basic versions, `web_search_20250305` and `web_fetch_20250910`. If the help desk looks up manufacturers' instruction pages, she should confirm that those basic versions are enough before selecting Hosted on Azure.